A daily diary for patient-reported outcomes, a DNA sequencing assay and a physical examination can all appear among a trial's efficacy evaluations. Other candidates, included only as applicable, are radiographic or other imaging, specimen collection with laboratory evaluations, further special assays or procedures such as immunology assays, pharmacokinetic studies, flow cytometry and microarray, other questionnaires or instruments, and procedures done as regular standard of clinical care. The list comes from Section 8.1, Efficacy Assessments, in `FDA-Clinical-Protocol-Template.md` of the clinical-trial-protocol skill in the anthropics/healthcare GitHub repository.